**One urgent run before the agent has been migrated**

The retirement date of an agent's model has passed, the agent hasn't been updated, and a task needs to run today. Claude Managed Agents (beta) normally answers session creation for that agent version with a 400 error. Supplying a supported model in the creation request substitutes it for the agent's retired one in that session. Supplying a retired model there draws a 400 error, and so does assigning one to an agent. The mechanism is the session override.